Before a product launch, Lena, who leads backend work on a recipe app, wants the number that applies to her workspace. She does not want to work out by hand whether a workspace setting or the company-wide one is in effect.

The `anthropic_workspace_rate_limits` data source in the Anthropic Terraform provider (public beta) reports this in `items.limits` as `value`, a Number. It is the workspace's value for the limiter type. When `source.type` is `workspace`, `value` is the workspace-level override; otherwise it is the organization's value. Organization values are listed only when `include_inherited` is `true`, so Lena turns that on to see both kinds:

```hcl
data "anthropic_workspace_rate_limits" "launch" {
  workspace_id      = var.workspace_id
  include_inherited = true
}

output "values" {
  value = [
    for i in data.anthropic_workspace_rate_limits.launch.items :
    [for l in i.limits : { type = l.type, value = l.value }]
  ]
}
```